**The encoder.py:260 inventory row**

The inventory row for `encoder.py:260` in run1-toml, the toml 0.10.2 Python-to-TypeScript migration preserved in Anthropic's code-migration-kit-with-claude-code, explicitly forbade deleting the flatten-loop branch in `TomlArraySeparatorEncoder.dump_list`. Following that row, Translation A (the rulebook-guided port) gave the variable a type wide enough for the branch to survive strict tsc:

```ts
t: Array<string|number|(string|number)[]>
```

According to the difference report, the row had anticipated exactly the case that mattered: a subclass whose `dump_value` returns an array.